**The IAM principal behind a Managed Agents worker on AWS**

The IAM principal that your self-hosted worker runs as on Claude Platform on AWS needs two grants before it can serve Claude Managed Agents (beta) sessions. The worker is the process that claims queued sessions and executes tool calls on your infrastructure.

- Attach the managed policy `AnthropicSelfHostedEnvironmentAccess`.
- Write a policy of your own that grants two AWS Security Token Service (AWS STS) actions, `sts:GetWebIdentityToken` and `sts:TagGetWebIdentityToken`.

The STS actions are required in addition to the managed policy.